If an admin has removed the access given to Anthropic during linking, an AWS account or a Google Cloud project keeps its link but loses the ability to be refreshed in Anthropic's Verification Portal. In AWS, that access is the `AnthropicVerification` role. In Google Cloud, it is read-only access to the project's basic details and IAM policy. Before a refresh is possible, you have to restore this verification access.